**`CLAUDE_CODE_SKIP_MODEL_ACCESS_MEMORY`**

`CLAUDE_CODE_SKIP_MODEL_ACCESS_MEMORY` is an environment variable for Claude Code on Amazon Bedrock. Set to `1`, it stops Claude Code from remembering model refusals. A refusal is what the startup model checks produce when your account can't invoke a model that Claude Code plans to run. Without the variable, Claude Code can keep that result on the machine for up to a day.

```bash
export CLAUDE_CODE_SKIP_MODEL_ACCESS_MEMORY=1
```